One dropdown drives two panels on a car rental company's usage page: project totals on the left, individual employees on the right. The dropdown lists every Claude project, and for some choices the right panel shows an error.

Project filters in the Claude Enterprise Analytics API each accept one kind of ID. The project filter on user activity takes classic project IDs only, and an ID that starts with `chan_` returns a 400 error. IDs with the `chan_` prefix belong to the new projects experience. Its endpoint, `/v1/organizations/analytics/projects`, takes the same query parameters as the classic project usage endpoint, but its `project_id` filter accepts `chan_` IDs only.

The page should inspect the prefix before sending anything. A `chan_` selection goes to `/v1/organizations/analytics/projects` with the employee panel disabled. A classic selection goes to `/v1/organizations/analytics/apps/chat/projects` and to the filtered user activity request.